**Two safeguards for a desktop that includes a shell**

Human approval and tight isolation are both called for once a task requires a terminal, run dialog or launcher. Approval should cover clicks along with keystrokes, since clicking can start a program. Isolation should confine any command to the reach that the task needs. Tasks without that requirement are better served by removing such applications. The risk comes from keyboard focus: with one of them focused, Claude's typed input is executed through the `type`, `key` and `hold_key` tools of the computer toolset, a beta part of the Python and TypeScript SDKs.